**Q: I'm new to hooks in the Python Claude Agent SDK. I want to run some logging code whenever one of the agent's tool calls fails. Is there an event for that?**

There is a dedicated one, named `PostToolUseFailure`. Version 0.1.26 of the Python Claude Agent SDK added this hook event type specifically for handling tool use failures. A hook is a callback of yours that runs on a given event, so your logging code belongs in a hook for `PostToolUseFailure`.

Two types arrived with it. `PostToolUseFailureHookInput` describes the input your callback receives, and `PostToolUseFailureHookSpecificOutput` describes the event's hook-specific output. You need SDK version 0.1.26 or later to use the event and its types.